# Work log: the afternoon we linked our Bedrock account

Context: our platform calls Claude on Amazon Bedrock and attaches a user profile ID (Anthropic's identifier for one end customer) to customer requests.

**13:10** Listed the AWS accounts. One sends user profile IDs, so it must be linked. Our own internal usage already runs in a second account, which stays unlinked. The link target has to be the organization that creates our user profiles, and no other.

**13:25** Marta asked whether we want Enterprise Frontier Safeguards or zero data retention for this account. We don't. Had the answer been yes, today's route would be wrong: that link always begins from AWS, not from the Verification Portal, and the Anthropic account team explains the procedure. The account also has no special access of its own, which mattered because linking can end such access and we can't unlink it ourselves.

**13:40** I'm an owner of the organization, and the step needs an admin or owner. Opened **Linked accounts** at `portal.anthropic.com` and started the link. Note for the wiki: an organization on Claude Platform on AWS gets to the portal differently. Its admin or owner signs in from AWS with the **Admin** role and clicks **Open Verification Portal** on the Grants or Programs page of the Claude Console (platform.claude.com/settings/grants).

**14:05** Passed the portal's instructions to Jun, who can manage IAM in the AWS account. He carried them out.

**14:50** Went back to the portal myself, since the person who started the link completes the verification. It asked what the account is used for. Chose **Customer use**, because it serves end customers. Read the question twice, as a later change might need Anthropic support.

**15:00** The portal shows the account as **Linked**, which marks the link complete.